An agent on `claude-opus-5-6` with adaptive thinking is asked whether a mug will sell out before a reorder lands. It looks up the product, reasons that 140 units at 45 a week last about 3 weeks, looks up the supplier, reasons about the 4-week lead time, and answers. That took three Claude API requests, yet they form a single assistant turn. The renewed reasoning after each tool result is called interleaved thinking.